**Q: How do I verify that a resumed Claude Agent SDK run really remembered the previous review?**

Compare the two runs and log the result. The Claude Cookbook's scheduled repository reviewer, written in Python, prints a `RESUME-LINK` line after the follow-up review, and three of its fields serve as the continuity proof:

- `same_session` is true when both runs report the same session id, which shows that the resume itself worked.
- `prior_review_id_echoed` is true when the `previous_review_id` in the follow-up's structured reply equals the id given to the first review.
- `recalled_findings` counts how many of run 1's finding ids the follow-up carried back, such as 2/2.

The recipe's recorded line ended like this:

```
same_session=True prior_review_id_echoed=True recalled_findings=2/2
```

When all three hold, the reviewer answered from the review it had already done.